A checkpoint of tree size 0 in the Access Transparency transparency log (beta) is a signed commitment to the empty log. If that is the checkpoint you hold, no consistency proof is needed, because every log extends the empty log. Adopt the latest checkpoint directly, without calling the Compliance API's `GET /v1/compliance/transparency_log/consistency` endpoint, whose `from` parameter must be at least 1.